Figma users get an included MCP server in Anthropic's product-management plugin, and Sketch and Adobe XD are given as the alternatives for design work. All three sit in one connector category. The plugin's files, kept in the knowledge-work-plugins repository on GitHub, call the connected tool in that category `~~design`.